Oksana had built a small React tutoring site with Vite, and the address of her signing server was pasted into three different files. Every time she moved the server she had to hunt for each copy.

The `zoom-meeting-sdk-web` skill, part of the partner-built Zoom plugin in Anthropic's knowledge-work-plugins repository, keeps these settings in a `.env.local` file. One variable holds the URL of the auth server, the backend that hands out Meeting SDK signatures; the skill's template puts it on port 4000. The other holds the SDK key.

```bash
# .env.local
VITE_AUTH_ENDPOINT=http://YOUR_AUTH_SERVER_HOST:4000
VITE_SDK_KEY=your_sdk_key
```

Her components then read both values through `import.meta.env`:

```tsx
const authEndpoint = import.meta.env.VITE_AUTH_ENDPOINT;
const sdkKey = import.meta.env.VITE_SDK_KEY;
```

A server move now means editing one line in `.env.local`.